The Anthropic Python SDK client, `anthropic.Anthropic`, accepts a `max_retries` argument that defaults to 2. Anthropic's complete Python loop for async tools on the Claude Messages API sets it to 10. With async tools, the application answers a slow tool call as running and sends the outcome later, so work is often in progress when a request fails. At the default, a short API overload would end the loop while that call is still running. Ten retries usually take under a minute, or longer if the API says how long to wait.

```python
import anthropic

client = anthropic.Anthropic(max_retries=10)
```